The ZoomInfo connector for Claude surfaces four kinds of information that its Claude marketplace listing presents as going "beyond static data": buying intent signals, funding events, hiring trends and executive-change scoops. ZoomInfo's claim is that these let a user know which accounts are in market right now.